The last tool that a manufacturing company's IT group rolled out worked perfectly, and almost nobody used it. The pilot had been staffed entirely by IT. Now the head of workplace technology is picking testers for a Claude deployment and wants colleagues in sales, legal, and procurement to pick it up from each other.

For an enterprise rollout of Claude Cowork, the product in which Claude executes multi-step tasks on a user's behalf, the answer is internal champions. Identify 2–3 per department and make them part of the pilot group. They are the people who drive peer adoption in the phase that follows technical setup. Choosing them belongs to assembling the rollout team, a planning step completed before touching any admin console. For three departments, she would name six to nine champions.